**Why one added dot changed which tools triggered a script**

Sofia, a mobile developer, has a script that Claude Code runs after certain tool calls. She added a dot and an asterisk to the filter text, and the script began firing for tools she never meant to include.

The filter is the `matcher` field of a Claude Code hook, and Claude Code picks an evaluation method from the characters it contains:

- `"*"`, `""`, or no matcher at all fires the hook on every occurrence of the event.
- A value made only of letters, digits, `_`, `-`, spaces, `,`, and `|` is an exact string, or a list of exact strings split on `|` or `,`, with optional surrounding whitespace.
- Any other character makes the value an unanchored JavaScript regular expression.

Sofia's dot turned an exact name into a regular expression. The `FileChanged` and `StopFailure` events use a narrower exact-match set: letters, digits, `_`, and `|` only.